**How do I tell a fallback credit token error from any other 400?**

*Writing error handling for refusal retries on the Claude API. Can I treat every 400 as a bad token?*

No, check the prefix. All token errors in the fallback credit beta (`fallback-credit-2026-07-01`) begin with `fallback_credit_token:`, as in this one:

```text
fallback_credit_token: has expired; retry without it
```

A 400 whose message lacks that prefix isn't about the token. It comes from the validation done by the fallback model, meaning the model that the retry targets. Token errors are 400 `invalid_request_error` responses by default. An exception is `fallback_credit_token: redemption temporarily unavailable`, which arrives as a 529 `overloaded_error`.